A user who looks for a switch to turn on web search in Claude and finds none may be using the new Claude experience, which does not include that toggle. Nothing has to be enabled in that case, because Claude goes to the web by itself whenever a search helps with the request. Asking for well-reviewed loose leaf tea samplers under $25, for instance, needs no preliminary setting change there.